A user who opens the side menu of the Claude app on Android and finds no gear at the bottom should look for their own initials or photo in that spot. The initials or photo stand in for the gear and lead to the same place. In Claude for Android, that place is Settings, the screen holding the Claude Pro upgrade options.